Marta is a vice president of engineering, and she has noticed a pattern on her teams. Five or six developers have picked up an AI coding tool on their own and use it daily, while the other engineers have not touched it. She wants to know how to go from that small group to everyone.

Anthropic wrote a guide for this question, titled "Scaling Agentic Coding Across Your Organization." Its audience is technical leaders like Marta, and it shares best practices for rolling out agentic coding tools, such as Claude Code, across an organization. The guide frames the central question this way: "How do you scale agentic coding tools from a handful of early adopters to an entire engineering organization?" Marta can find it among the guides on claude.com, where it is listed as a 37-minute read.